**How is a name like `us.anthropic.claude-opus-5-6` put together, and which part controls where Bedrock sends my request?**

That string is an inference profile ID, the value you pass to call a Claude model on Amazon Bedrock's `bedrock-runtime` endpoint. It has three parts: a prefix, a period, and the base model ID. Here the prefix is `us` and the base ID is `anthropic.claude-opus-5-6`, which is Claude Opus 5.6.

The prefix controls routing. It sets where AWS sends the request through cross-region inference (CRIS). The prefixes are `global`, `us`, `eu`, `jp` and `au`, and each model takes its own subset of them. Claude Opus 5.6 takes `global` and `us`, so this ID calls the same model with global routing:

```text
global.anthropic.claude-opus-5-6
```